**Reading `enabledInChat` in estate-and-tax-brief**

estate-and-tax-brief, a skill in Anthropic's Claude for Financial Advisors plugin, tells Claude which field to read when the `ListConnectors` tool returns entries: `enabledInChat`, not `connected`. It describes this combination as authenticated but switched off for the current chat:

```
connected: true
enabledInChat: false
```

In that case Claude is to tell the advisor they can enable the connector there, and not report it as unconnected. A missing or `null` value for `connected` means unknown, not disconnected.